**What should the message that turns on orchestration mode say?**

*I'm new to Claude API agents and want the model to delegate to subagents without spawning the maximum every time. What wording does Anthropic's example use?*

Its enter message, a mid-conversation system message (supported models and platforms only), ranks an exhaustive, correct answer above a fast one. It asks for the Workflow fan-out tool on each substantive task, sized to how the problem naturally divides and not to the tool's ceiling, and it limits solo work to conversational or trivial turns. In Python:

```python
MODE_ENTER = (
    "Orchestration mode is on: optimize for the most exhaustive, correct answer rather than "
    "the fastest one. Use the Workflow tool on every substantive task, sized to the problem's "
    "natural decomposition rather than the maximum the tool allows. See the Workflow tool's "
    "description for standing consent, granularity guidance, and quality patterns. Work solo "
    "only on conversational or trivial turns."
)
```